When Claude looks up a scientific template in BioRender's library or finds a file in someone's BioRender account, it reaches that service through a remote connector. Support for remote connectors is the Claude capability that the BioRender integration relies upon. This is why setup takes place among Claude's connectors: individuals find BioRender in the connectors directory, and Organization Owners on Team and Enterprise plans add it under Organization settings > Connectors.